Reading `stop_reason` is the step that tells Claude Messages API code what to do with a response. The field reports why Claude stopped generating, and its value points to one of four actions: use the output as it stands, continue the conversation, retry the request, or fall back to another model. In this Python example, the value is taken from the response object before any of those choices is made.

```python
client = anthropic.Anthropic()

response = client.messages.create(
    model="claude-opus-5-6",
    max_tokens=1024,
    messages=[{"role": "user", "content": "Hello!"}],
)
print(response.stop_reason)
```